In the "Tokenomics on AWS" webinar, scheduled by Anthropic and AWS for October 21, 2026, the first of two before-and-after cost comparisons concerns three products on Amazon Bedrock: Claude Code, Claude Enterprise and Claude Desktop. It will cover admin setup, spend controls and default model settings for them. Attendees are expected to learn how to set up those admin and spend controls and how to choose default models and settings that keep cost in check.